**One specialist agent needs a site that none of my other agents use. Where does that permission have to live?**

If the session's agent has an allowlist, the site has to be in it. In a Claude Managed Agents multiagent session (beta, header `managed-agents-2026-04-01`), an agent listed in `predefined_agents` of `subagents` can narrow what `web_search` or `web_fetch` reaches but can never widen it. Putting the site only in the specialist's own `allowed_domains` grants nothing when the session's agent doesn't permit that host, and a host that the session's agent blocks stays blocked.

Add the site to the `allowed_domains` of the session's agent, make sure that any agent calling the specialist permits it too, and give the other listed agents narrower lists that leave it out.